**Q: What does the Claude for Nonprofits Team plan cost, and how many seats can we buy?**

Anthropic lists two prices for the Claude for Nonprofits Team plan. "Nonprofit standard" is $8 per user per month. "Nonprofit access" is $3 per user per month and is for nonprofits based in low- or middle-income countries. The Team plan is meant for organizations purchasing between 2 and 150 seats, so a single seat isn't an option: the minimum is 2. Three conditions come with these figures. Usage limits apply, the listed prices leave out any applicable tax, and Anthropic can change prices and plans at its discretion.